**Error or repeat request: choosing a reply to a failed MCP retry**

A Model Context Protocol (MCP) server that cannot complete a retried request picks its reply by cause. Did the client omit information that was requested and is necessary for processing? Then a new `InputRequiredResult`, which asks for the input again, is the recommended response. Was the JSON malformed, the schema invalid, or the failure internal to the server? Then a JSON-RPC error response with a suitable code and message is recommended. Both are SHOULD-level rules of the Multi Round-Trip Requests (MRTR) pattern in specification version 2026-07-28.